For structured outputs and strict tool use, the Claude Messages API has a dedicated stop reason named `schema_enforcement_failed`. It appears in the `stop_reason` field and can tell you that the output does not match the schema you supplied, which happens in rare cases. The signal applies to models later than Claude 5.5. A response that carries it should be discarded, with its tool calls left unrun.